Recent turns can vanish when code written for a blocking compaction loop is reused with a summary request that ran alongside the conversation. The summary covers only the messages that were sent, yet the history has gained more since then. The fix with the Anthropic Python SDK is to save the message count as `sent` when the request starts, check the response's stop reason, and replace just that many leading messages. This partial replacement is the swap in background compaction, a Claude API beta.

```python
def swap_in(history, summary, sent):
    if summary.stop_reason == "compaction":
        history[:sent] = [{"role": "assistant", "content": summary.content}]
```